**`--git-ssh-rewrite <host>`**

On a runner in a Claude Code self-hosted environment (cloud sessions run inside your network; public beta on Team and Enterprise plans), this flag converts HTTPS repository URLs for the named host into SSH URLs before clone. It is meant for git hosts that accept only SSH and for runner hosts that have nothing but an SSH key. Adding this to the runner command:

```
--git-ssh-rewrite github.com
```

turns `https://github.com/owner/repo` into `git@github.com:owner/repo`. The SSH connection has to succeed without a prompt.